Overriding the model for one Claude Managed Agents session (beta) also decides where its model requests are served. An agent's geography pin doesn't survive an override that fails to restate it; the workspace's `default_inference_geo` applies instead. To keep or set a pin, supply a value, which is validated against the workspace's `allowed_inference_geos` when the session is created. The value goes in `inference_geo`, within the `model` object of `agent_with_overrides`.